A partnerships manager at a software company already works with Claude for much of her day and wants to know whether she can run her partner program from the same place, instead of switching to another tool each time a question comes up. The EULER plugin addresses this. EULER is listed in the Claude marketplace, and its listing describes two purposes: managing a partner program with Claude, and accessing the Partner Data Lake with Claude. The listing's summary reads, "Manage your partner program and access your Partner Data Lake with Claude." To start using it, she opens the EULER page in the marketplace at claude.com/marketplace/plugins/euler and selects Add to Claude, which opens in a new tab.